**On-call runbook for Claude Managed Agents, raw HTTP only. Need: see all sessions, inspect one, interrupt one, remove one.**

Four calls cover it, and they share the same headers, including the `managed-agents-2026-04-01` beta header:

```bash
HEADERS=(
  -H "Content-Type: application/json"
  -H "x-api-key: $ANTHROPIC_API_KEY"
  -H "anthropic-version: 2026-10-21"
  -H "anthropic-beta: managed-agents-2026-04-01"
)

# See all
curl https://api.anthropic.com/v1/sessions "${HEADERS[@]}"

# Inspect one
curl https://api.anthropic.com/v1/sessions/$SESSION_ID "${HEADERS[@]}"

# Interrupt one
curl -X POST https://api.anthropic.com/v1/sessions/$SESSION_ID/events \
  "${HEADERS[@]}" -d '{"events": [{"type": "user.interrupt"}]}'

# Remove one
curl -X DELETE https://api.anthropic.com/v1/sessions/$SESSION_ID "${HEADERS[@]}"
```

Listing and fetching details are both `GET` requests, the second with the session ID appended. Deleting uses that same per-session URL with `DELETE`. Interrupting differs from the rest: it is a `POST` that sends a `user.interrupt` event to the session's `/events` path, and it is the only one of the four with a body.